**Timeline of a `feature-risk-assessment` Run**

This sequence traces one run of the `feature-risk-assessment` skill in the `product-legal` plugin from Anthropic's claude-for-legal repository, from invocation to handoffs.

**Invocation.** Either the `launch-review` skill flags a novel issue, or a user asks in words such as "what could go wrong with", "deep dive on this risk" or "risk assessment for [feature]".

**Matter check.** The skill reads `## Matter workspaces` in the practice-level CLAUDE.md. If `Enabled` is `✗`, the default for in-house users, it uses practice-level context and the matter machinery stays invisible. If workspaces are enabled but no matter is active, it asks which matter applies and tells the user to run `/product-legal:matter-workspace switch <slug>` or say `practice-level`.

**Context loading.** With a matter active, the skill loads that matter's `matter.md` for context and overrides. Other matters' files are never read unless `Cross-matter context` is `on`.

**Drafting and saving.** The skill writes the feature risk assessment (FRA). Matter outputs go to `~/.claude/plugins/config/claude-for-legal/product-legal/matters/<matter-slug>/`.

**Alongside or immediately after.** If an AI feature prompted the deep dive, `/ai-governance-legal:aia-generation [feature]` runs. It produces the AIA, the governance record for the AI system. That record does not duplicate the FRA, which is the product-legal document that frames the decision.

**Remaining handoffs.** New data collection or processing calls for `/privacy-legal:pia-generation [feature]`, which yields the privacy document known as the PIA. Both the FRA and the PIA must exist, and the likely overlap between the FRA's risk section and the PIA's is flagged to avoid repeated work. A new AI vendor calls for `/ai-governance-legal:vendor-ai-review [vendor agreement]`, unless that review already happened during the launch review.